**Q: A big contract just came up and the money would be great for us. Does the grant-rfp-writer skill let you bid first and sort out staffing afterward?**

No. The gotchas file for grant-rfp-writer, a skill in Anthropic's small-business plugin (knowledge-work-plugins repository), lists bidding because the dollar figure is attractive and worrying about staffing later as a mistake. Before drafting, the skill runs a go/no-go, its decision on whether to bid at all. Delivery capacity is check 4 in that sequence, and it comes before fit and before the odds of winning. The file's reasoning is that poor performance damages an organization's past performance record, the asset that wins later work, and that for a small organization one bad record closes many doors for years.